**Our workspace runs Claude Opus 5.5 under Legacy ZDR. Does that arrangement carry over when we try Claude Fable 5.2?**

Not by default. Claude Fable 5.2 requires 30-day data retention. It isn't available under a legacy zero data retention (Legacy ZDR) arrangement unless Anthropic expressly authorizes it.

Sort this out before anything else in the migration, in one of two ways: enable 30-day retention for a workspace, or contact your Anthropic account team. If you skip the step and just change the model ID to `claude-fable-5-2`, every request to Claude Fable 5.2 on the Claude API comes back as a 400 `invalid_request_error`. The same applies whether Legacy ZDR covers the whole organization or a workspace.